# Finding the Productised Tool That Matches a Task

This guide pairs common lead-tracking tasks with tool names from Productised, a Claude marketplace plugin. The pairings rest on the wording of the names and on the plugin's own description. That description claims that submissions can be reviewed, the hottest leads surfaced and analytics tracked from a Claude conversation, and it states: "Custom branding, hosting, and domains included."

**To see the strongest prospects,** look to `get_hot_leads`. Its name echoes the Productised claim about surfacing the hottest leads.

**To follow performance,** the matching name is `get_analytics`, which corresponds to the stated ability to track analytics.

**For the questions on a form,** the retrieval tool is `get_form_questions`.

**When the concern is a domain,** use the name `get_domain_status` as the starting point. Domains are one of three things that Productised describes as included, alongside hosting and custom branding.

**For credits,** the tool is `get_credits`.

All five of those names begin with `get_`. Outbound work falls to a separate set of three tools, each with "outbound" in its name:

1. If the task is turning on personalisation for outbound use, the name to know is `enable_outbound_personalisation`.
2. If the task calls for one outbound URL, it is `generate_outbound_url`.
3. If the task calls for several outbound URLs produced from a CSV file, it is `generate_outbound_urls_from_csv`.